The maintainer of an open-source charting library has an agent triage issues inside the project's repository. One morning she merges an outside pull request that fixes a typo and also edits a Markdown file under `.claude/skills/`. She had skimmed that change as harmless text.

In Claude Managed Agents, that file is an instruction to the agent. When a cloud sandbox session mounts a repository through the `github_repository` resource, skills in the root `.claude/skills/` directory load at session start with no review step. Repository skills are therefore part of her trust boundary: the set of inputs able to direct what the agent does.

Anyone who can commit to the mounted repository can add or edit that content. The change can arrive through a merged external PR, a compromised dependency or a contributor, and a session that checks out that state loads it.